# Decision Guide: Which Carta Investors Skill Fits the Request?

Carta Investors, a plugin on the Claude marketplace, divides fund work among separate skills. Four of them can be told apart by what is being asked. Below, LP means limited partner and GP means general partner.

**Is the request about an audit?** Use `carta-audit`. It deals with a fund's audit documents on Carta and serves either an auditor or a GP. Phrases such as "start my audit" or "which funds can I audit" trigger it, and so does asking to download, export or zip a fund's audit documents.

**Is it about a fund's closings?** Use `carta-closings-companion`, which lets a user work closings from chat. Typical prompts, with placeholders for the fund name, are "show closing contacts for {fund}" and "who are the prospects on {fund}?". It also answers "which LPs have countersigned?" and "what have LPs entered so far", and it can invite an investor to subscribe.

**Is it about who invested in a given portfolio company?** Use `carta-co-investors`, which is also the skill for co-investor analysis generally. It builds an interactive report from SPA (stock purchase agreement) and cap table data in Carta, with clickable portfolio drill-downs.

**Is it about financial statements across several entities?** Use `carta-consolidating-financial-reports`. The output is in Excel, and the choices are a consolidating P&L (income statement), a consolidating balance sheet and a consolidating trial balance, taken singly or as a set of three.